**The Claude Academy use cases page**

Claude Academy keeps a collection of practical examples at academy.claude.com/use-cases. The examples range across five kinds of work: research, writing, coding, analysis, and everyday tasks. They are meant both for people who work solo and for people who work with a team.

Three headings divide the collection. The first is Claude.ai, the second is Claude Cowork, and the third is "More ways to use Claude". Claude in Chrome has no heading of its own, and its use cases appear under the third one. A reader who wants to learn what Claude in Chrome can be used for should therefore look under "More ways to use Claude".

Each Claude in Chrome entry has a title that names a task, the product name, and a time in minutes. Two entries show the pattern. "Clean up promotional emails" is listed at 15 minutes and covers using Claude in Chrome to clear out promotional email. "Prepare and plan from your calendar" is listed at 10 minutes and covers using Claude in Chrome to get ready and make plans based on what a person's calendar holds.

Some entries also carry a tag such as Personal, Sales, or Product, but these two do not. The promotional email entry and the calendar entry show only the product name and the time.